**Shrinking the damage a hijacked browsing task can do**

Injected page instructions can only touch what Claude has access to, so the less sensitive data and the fewer sensitive actions within reach, the smaller the harm. Take a task that must look up order history behind a login. A dedicated account with low privileges should handle it, and a person should still approve every account-changing step. Isolating Claude this way is the recommended containment for prompt injection when using the Claude API's browser use tool, `browser_toolset_20260801`.